Of the two Model Context Protocol (MCP) transports that run over HTTP, Streamable HTTP is the one that existing implementations SHOULD migrate to, and its predecessor is the one that new implementations SHOULD NOT adopt. Deprecation of the predecessor dates from protocol version `2025-03-26`. Revision 2026-07-28 lists it as Deprecated under the feature lifecycle policy (SEP-2596), and a future revision may remove it. That older transport is HTTP+SSE (Server-Sent Events), from protocol version 2024-11-05.